Ravi has inherited a five-year-old booking system and wants to know whether it contains security holes. None of the code is new, and he half hopes to point a tool at the live site's address.

In Claude Code, two routes work for existing code. For a focused look, Ravi asks Claude in a session to review a specific file or directory:

```text
Review src/auth/ for vulnerabilities.
```

For a deeper multi-agent scan of the whole repository, he uses the Claude Security plugin. The `/security-review` command does not fit, since it covers only the changes on the current branch. The security-guidance plugin does not fit either, because it reviews changes Claude is writing.

Whichever route he takes, the review reads the code in his checkout. It does not examine a running site or a deployed service.